**Short values as flags, the system prompt from disk**

An agent's name and model fit on a command line, while its system prompt may be kept in a text file. The `ant` CLI for the Claude API accepts that split in a single beta command, with a YAML document on stdin pointing to the file through an `@` reference:

```bash
ant beta:agents create \
  --name "Researcher" --model '{id: claude-opus-5-6}' <<'YAML'
system: "@./prompts/researcher.txt"
YAML
```

This works because `ant` merges the stdin document with the flags. Had the YAML also set `name`, the request would carry the `--name` value, as flags take precedence.